A code-review product has Go and TypeScript services behind a gateway that reads `X-Api-Key`. The SDKs for Claude API version `2026-10-21` send keys as `Authorization: Bearer <key>`, so the team sets the old header on each client by hand. Regular calls carry it, but requests from the SDK's environment work poller and worker do not.

That omission is expected, because the poller and worker are given their own key. In the Anthropic Go SDK, `environments.WorkPoller` and `environments.EnvironmentWorker` leave a hand-set `X-Api-Key`, such as one from `option.WithHeader("X-Api-Key", apiKey)`, out of their own requests. In the TypeScript SDK v1, the environment work poller and worker leave both `X-Api-Key` and `Authorization` entries of `defaultHeaders` out of theirs.

The client-level workaround therefore doesn't reach this traffic. The team's other option is to change the gateway to use `Authorization`.